**Finding out which plugins an organization installs and invokes**

An administrator who wants install and invocation counts for each plugin used across Claude Code, Cowork, and Chat and Cowork unified (Cowork's features available inside claude.ai chat) can get them from the Claude API. The data arrives in pages, ordered by plugin name, and the caller needs an API key with the `read:analytics` scope. The call is named Get Plugin Usage, belongs to the beta organization analytics API, and is made with `GET /v1/organizations/analytics/plugins`.